An estimator's approval at Gate 3 covers the list of operations and leaves the tooling unconfirmed, so tool diameter, flute count, stepover and depth of cut are stated as assumptions on each operation. Diameter and flutes feed the arithmetic directly: multiplying SFM by 3.82 and dividing by tool diameter gives spindle speed, speed times chip load times flutes gives feed, and cut length divided by feed gives time. This per-feature calculation is the core of the feature path in quote-build, the quoting skill of the Claude for Manufacturing plugin.